Imagine an agent on the Claude API that planned three calls to tools with `strict: true`, and the response stopped early during the second. If that second call fails its schema, it disappears along with the third, and a streaming client can be left with an open block. If the stop came from the context window limit, a refusal or a stop sequence, a truncated second call might survive because it matches the schema, yet carry a half-written value. Both outcomes are avoided by running tools only when `stop_reason` is `tool_use`.